`/code-modernization:modernize-uplift $system` is the Code Modernization plugin's command for a same-stack uplift, with `$system` naming the system. Besides general failing tests and differences in an uplift, the plugin's `modernize-verify` command points to it in two specific cases. The first is a baseline that was typed by hand, which the uplift command measures again in its Step 4. The second is a silent delta that no test names, which gets a characterization test there.